**When to clean up after a Zoom local recording**

Cleanup comes last in a Windows app that records locally with the Zoom Meeting SDK, because MP4 conversion takes place after `StopRecording()` and the app has to wait for it. The Zoom plugin's integration example, in Anthropic's knowledge-work-plugins repository, polls at one-second intervals using `Sleep(1000)`, calls `processRecordingFile()` once the encoder process is no longer running, and only then runs the three cleanup calls below. The process it waits on is Zoom's encoder, `zTscoder.exe`.

```cpp
if (meetingService) DestroyMeetingService(meetingService);
if (authService) DestroyAuthService(authService);
CleanUPSDK();
```